**Q: I want to run line-based text replacements in a Claude Code MessageDisplay hook. Will the text arrive chopped in the middle of a line? And does that change under `claude -p`?**

Line-based processing works well here. MessageDisplay hooks run while an assistant message is shown, and the `delta` input field holds the lines completed since the previous batch, with their terminating newlines included. Every batch consists of whole lines, with one exception: the final batch of a message may end mid-line.

Non-interactive runs behave differently. In Agent SDK queries and `claude -p` runs, Claude Code calls the hook once per assistant message, after the message completes, and `delta` carries the entire message. A hook that collects `delta` for each message ends up with the same total text in both modes.